Three turns into a quote, a customer tells a moving company's estimator bot that the piano is coming too. The bot runs on Claude Sonnet 5.5, and its developer sees three places to record the piano: the system prompt, the inventory message from turn 2, or a fresh message.

Claude Sonnet 5.5 has preserved thinking, so the Claude API's prefix check compares each returned thinking block with the `system`, `tools`, and messages before it. The options come out differently:

- Changing `system` (or `tools`) invalidates every thinking block already present, from turns 1, 2, and 3.
- Changing turn 2's message leaves turn 1's thinking valid and invalidates the thinking from turns 2 and 3.
- Adding the piano in a new message at the end keeps all thinking valid.

The thinking Claude produces for turn 4 is valid in all three versions. The third option is the one to build.